List User Profiles and Get User Profile are the two GET endpoints of the Claude platform's User Profiles API, where a user profile is a registered end customer of a platform.

```
GET /v1/user_profiles
GET /v1/user_profiles/{user_profile_id}
```

The first, List User Profiles, returns the profiles in the caller's organization, and its default order puts the newest first. The second, Get User Profile, takes a profile's ID in the path and retrieves that one profile so its stored details can be checked.